**Spending fewer tokens on file edits in a coding agent**

To cut the output tokens an agent spends on minor file changes, ask it to keep edit tokens to a minimum and to edit surgically whenever the final file would be unaffected. Two sentences are enough, appended to the system prompt or to the opening user message. On small and medium changes, this brings Claude Fable 5.1 in line with Claude Fable 5, which rewrites whole files less often. It is Anthropic's instruction for preferring targeted edits over whole-file rewrites.